A former machinist retraining as a programmer asks whether software built by AI agents has anything like the shop equipment that made his parts come out identical every time. Datadog borrowed that very idea. In a July 21, 2026 claude.com article about Claude Code, VP of engineering Sesh Nalla describes Temper as Datadog's attempt at a universal machine tool for agentic systems, meaning the smallest kernel required for agents to build what they need safely and precisely.

Machine tools are manufacturing's jigs, fixtures, gauges and mills. They produce precise, repeatable parts that are composable, inspectable and replaceable, and that assemble into engines or aircraft. Nalla argues that agents building and operating mission-critical systems need the equivalent. Agents give Temper specifications, much as an operator gives a CNC machine the required screw threading.